The setup checklist in front of Amara has items marked Claude Platform, items marked Claude Enterprise, and items with no label. Her crop-rotation planner uses Claude Models on Google Cloud (Anthropic managed), which matches neither heading, and she wants it on the company's own encryption key.

For customer-managed encryption keys (CMEK) with Google Cloud KMS on that product, the Claude Platform prerequisites apply, along with every prerequisite that names no product. So she needs a workspace that retains data (ideally new, since existing data stays under Anthropic's key), CMEK turned on for the organization, the Compliance API on, Anthropic's approval for Access Transparency, her Anthropic organization ID, and the Google Cloud preparations.

Two details differ from Claude Platform. She needs the `roles/claude.admin` IAM role instead of Organization Admin, and she opens the Claude Console from Google Cloud.